**A passing smoke test as EFS evidence**

*Our deploy check sends one Messages API call and goes green if Claude answers. Good enough to say EFS is live for that service?*

That check shows only that the call worked. Enterprise Frontier Safeguards (EFS) is turned on per workspace, and a Messages API request travels through whichever workspace its credential acts on. If the service's credential points at the wrong workspace, the request can still succeed, just without EFS.

Verify the workspace instead, by credential type. For CLI sign-in, look at `ant auth status`. For a federation token whose rule covers several workspaces, check `workspace_id` in the token exchange. For a multi-workspace credential, check the `anthropic-workspace-id` header. For a single-workspace Developer API key, check the key's scope.